**Q: Is `@modelcontextprotocol/ext-apps` mandatory? I keep my dependency list as short as I can.**

No. The `App` class in the `@modelcontextprotocol/ext-apps` package is a convenience wrapper for building MCP Apps, the interactive HTML interfaces that Model Context Protocol servers return for display in a chat. You can skip it and implement the MCP Apps postMessage protocol yourself, which makes sense if you want to avoid dependencies or need tighter control. That protocol is a JSON-RPC dialect of MCP, with messages such as `tools/call` and `ui/initialize`, and its specification is in the modelcontextprotocol/ext-apps GitHub repository.